**Internal failures at the gateway or cloud provider**

An LLM gateway, Amazon Bedrock, Vertex AI, or Microsoft Foundry can fail internally while handling a request from the Claude for M365 add-ins. The user can retry and should bring a recurring failure to the IT admin. Gateway logs are the place to look for upstream provider errors, for example by running `docker logs litellm` on a LiteLLM gateway. In the add-in, such a failure appears as a 500 or another server error.